`ant apply` belongs to the Anthropic CLI and manages Claude Managed Agents resources. It is the recommended tool under one condition: the project does not already use Terraform. In that situation it is a better fit than adopting the Anthropic Terraform provider (`anthropics/anthropic`), which is in beta and can make breaking changes.